**Q: My colleague tested our encryption key in the Claude Console, while I plan to add it on claude.ai. Is one of those checks stricter than the other?**

No. There is one check for customer-managed encryption keys (CMEK), and three actions run it:

- **Verify** in the Claude Console
- **Add** on claude.ai
- the validate call in the Admin API

When the check fails, the Claude Console displays **Connection failed**. Switching to another entry point doesn't give you a different test, so look for the cause in the key's setup. The causes depend on the provider: AWS KMS, Google Cloud KMS and Azure Key Vault each have their own list.